Hana builds tools for a conference organizer who wants discussion rooms set up, adjusted and filled with names ahead of time. She is writing the setup screen of a Windows app and must find out what permits that work.

The Zoom Windows Meeting SDK gives these powers to the Creator role, exposed as `IBOCreator`. As the breakout rooms guide in the partner-built Zoom plugin (in Anthropic's knowledge-work-plugins repository) describes it, Creator creates and modifies breakout rooms, configures their settings and preassigns users. Among the guide's typical role combinations, only the host's includes Creator.

Hana's listener receives the interface through `onHasCreatorRightsNotification(IBOCreator* pCreatorObj)`. The guide checks the pointer before using it to create a room:

```cpp
if (!creator) {
    std::cerr << "[BO] ERROR: No creator role" << std::endl;
    return;
}
bool success = creator->CreateBO(L"Discussion Room 1");
```